**How can I test that my app treats a child, a teenager and an adult differently at sign-up?**

The Proxy Mail QA plugin in the Claude marketplace has a skill for this, named `age-and-region-testing`. It tests an app's age gate, its parental consent step, its 18+ or 21+ content and its country rules. To do that, the skill uses Proxy Mail QA test accounts that each have an exact age or a country. The ages it names include accounts under 13 and teenagers.